Claude Code managed settings, the administrator policy for Claude Code, have a side effect on organizations whose developers sign in to the Enterprise Admin Console from Claude Code. New managed settings, such as those deployed to add a key for Claude Desktop on third-party (3P), must also name the organization. If they do not, Claude Code in the terminal and in VS Code ignores the console settings. An administrator checks for this case before deploying.